When a Claude account is tied to a university's partnership with Anthropic, the product behind it is Claude for Education. Anthropic classifies it as commercial, which places it alongside offerings such as the Anthropic API and Claude for Work. It is not grouped with the consumer products. Those include the Free, Pro and Max plans of Claude, and the consumer label still applies when an account from one of those plans is used with Claude Code.